**Pauses, stages and errors all happen inside an open run**

Work starting, a pause, a stage change and an error report can each occur while a workflow run (one execution of an agent-written, multi-agent program) remains unfinished. Claude Managed Agents, in beta, reports them as `workflow_run.status_running`, `workflow_run.status_idle`, `workflow_run.phase_started` or `workflow_run.phase_ended`, and `workflow_run.error`. None of these closes the run. The term for this unfinished condition is open: it begins at `workflow_run.created`, covers both running and idle time, and lasts until `workflow_run.status_ended`.